**Both `pause_turn` and `tool_use` responses can leave a server tool call unanswered. Can a single handler cover the two?**

Keep them separate, since the Claude API expects a different follow-up for each.

`stop_reason: "pause_turn"` tells you that the server-side agentic loop, in which the API runs tools such as web search, was paused on a long-running turn. You continue by passing the paused response back unchanged. A request that enables the Resumable Messages beta uses the response's resumption token for this.

`stop_reason: "tool_use"` with an unanswered `server_tool_use` block tells you that Claude called a server tool and one of your client tools together. Run the client tools and reply with a user message holding only their `tool_result` blocks. Both follow-ups must include the same tools as before.